**Q: I'd like an agent that lists every TODO in my repo along with who wrote it. With the Claude Agent SDK, do I have to script "grep first, then git blame" myself?**

No, you describe the goal and the agent picks the steps. Call `query()` with a JSON Schema for the output (`outputFormat` in TypeScript, `output_format` in Python) and this prompt:

```text
Find all TODO comments in this codebase and identify who added them
```

The prompt names no tools. In the Claude Agent SDK's TODO tracking example, which uses this wording, the agent runs the Grep tool to locate the TODO comments and the Bash tool to run git commands that return blame information for each one. It then combines both sets of findings into a single structured response, which you read from `structured_output` on the result message.